Moving a tool-using workload from Claude Opus 4.7 to Claude Opus 4.8 cuts a fixed per-request overhead from 675 tokens to 290 when `tool_choice` is `auto` or `none`, and from 804 to 410 when it is `any` or `tool`. On Claude Sonnet 5 the corresponding pair is 354 and 474, and both Claude Haiku 5.5 and Claude Opus 5 use 286 and 406. All figures assume at least one tool. The overhead is the tool use system prompt that the Claude API includes automatically.